**Q: First time setting this up by hand: which environment variables switch Claude Code over to Amazon Bedrock? A coworker said the region variable is always mandatory.**

The switch is `CLAUDE_CODE_USE_BEDROCK`, set to `1`. In Bash or Zsh:

```bash
export CLAUDE_CODE_USE_BEDROCK=1
export AWS_REGION=us-east-1
```

In PowerShell:

```powershell
$env:CLAUDE_CODE_USE_BEDROCK = "1"
$env:AWS_REGION = "us-east-1"
```

Your coworker is mistaken about the second line. You need `AWS_REGION` only when you want to override the region on your AWS profile, or when the profile has no region. If your profile already sets the region you want, leave that line out. AWS credentials are configured separately from these variables.